**Why the Claude Office add-in gateway needs a dedicated provider credential**

A provider credential given to a LiteLLM gateway for the Claude for M365 add-ins should serve that gateway and nothing else. The reason is that the proxy can send requests to paths never listed in its `config.yaml`: any provider path can be forwarded, authenticated with the gateway's own provider credential. The LiteLLM capability behind this is called pass-through routes, and accounting for it is part of securing the gateway ahead of rollout.